`allowed_hosts` is a read-only List of String in the `anthropic_beta_environments` data source of the Anthropic Terraform provider. It specifies the domains that the container can reach. The attribute belongs to the `limited` network policy, one of two policy types for a cloud environment, and sits in the nested schema `items.config.cloud.networking.limited`.